**MCP OAuth credentials and auto-refresh**

MCP OAuth credentials held in a Claude Managed Agents vault have auto-refresh. A vault is the store in which Anthropic manages credentials for the developer, and OAuth is one of the two forms of MCP credential it takes. The remaining form is the static bearer token. An OAuth credential also has its own validation operation, McpOauthValidate. Whichever form is stored, the vault is attached to a session with `vault_ids`. Managed Agents is in beta under the header value `managed-agents-2026-04-01`.